Public beta was the release stage of Anthropic's misuse-detection offering for enterprises on November 23, 2026, when Anthropic published an interview with KPMG's Todd Lohr, the firm's US Vice Chair and Head of Client Technology & Innovation. Lohr's firm had been given an early look at the program and discussed how it would fit into KPMG's work with sensitive client data. The offering in beta was Enterprise Frontier Safeguards, abbreviated EFS.